# `allowed_callers` and `caller`: a request field and a response field compared

Two similarly named fields appear in programmatic tool calling, the Claude API feature in which Claude calls your tools from code in a code execution container. The feature requires tool version `code_execution_20260120` or later. Claude Haiku 4.5 accepts those versions but doesn't support the feature, while `claude-opus-5-6` does.

The first field, `allowed_callers`, is yours to write. It sits in a tool definition and states which contexts can call that tool. Setting it to `["code_execution_20260120"]`, with `code_execution` in the request's `tools` list, makes the tool callable from code and guides Claude to use only that route. The value `["direct"]`, which applies when the field is omitted, guides Claude toward direct calls, and `["direct", "code_execution_20260120"]` permits either.

The second field, `caller`, is written by the API. It appears on every `tool_use` block and reports what happened: `{"type": "direct"}` for a traditional call, or `{"type": "code_execution_20260120", "tool_id": "srvtoolu_abc123"}` for a call from code.

The two do not always mirror each other, for two reasons.

**Version strings.** A request may use `code_execution_20260521`, and `allowed_callers` accepts that string interchangeably with `code_execution_20260120`. Either tool version satisfies either listing. The response, however, always reports `code_execution_20260120` as the programmatic caller.

**Guidance is not enforcement.** The request field controls how the tool is presented and is validated against `tool_choice`. A supported model such as `claude-opus-5-6` is strongly guided to follow it, yet no hard API-level block stops a direct call. A tool listed as code-only can therefore still arrive with `caller.type` set to `direct`, and the client should be ready to handle it. Do not treat `allowed_callers` as a security boundary.